The Couchbase plugin for Claude includes one MCP server and four skills. The server is listed as Couchbase and is marked "Runs on your computer." The four skills are `couchbase-data-modeling`, `couchbase-mcp-setup`, `couchbase-natural-language-querying` and `couchbase-query-optimizer`. They cover data model design, server configuration, plain-English querying and the tuning of slow queries respectively.